**Telling the two Google Cloud offerings apart when a Rust service adds user profiles**

Claude is available on Google Cloud in an Anthropic managed form and a Google managed form. A Rust developer adding user profiles, which attribute requests to end customers, should first establish which one the service uses.

With Claude Models on Google Cloud (Anthropic managed), the profiles live in your own organization on that platform. Creation calls authenticate with Google Cloud credentials rather than an API key, and they go through the latest version of that platform's SDK client or to the organization-level base URL. A business that offers zero data retention (ZDR) for end customers accepts the **Platform Zero Data Retention terms** in the Verification Portal, just as it would on Claude Platform on AWS.

With Claude Models on Google Cloud (Google managed), the profiles are created in an Anthropic organization on another platform, and requests go through the latest version of a client named after Vertex. In Rust it is created with `vertex::Client`. Other languages use these names:

- Python: `AnthropicVertex`
- C#: `AnthropicVertexClient`
- Go: `vertex.WithGoogleAuth()`
- Java: `VertexBackend`
- PHP: `Anthropic\Vertex\Client`
- Ruby: `Anthropic::VertexClient`

Hand the ID to this client's user profile argument, and the client sends the `anthropic-user-profile-id` header.

Timing also matters on the Google managed offering. A freshly created profile can take a minute or more to get there, so the Rust service should create it as part of end customer sign-up instead of just before that customer's first request.